**If an issue never blocked a launch in our past reviews, the product-legal plugin will just treat it as low risk, correct?**

That is the inference Claude is warned against. The `cold-start-interview` skill in Anthropic's product-legal plugin (claude-for-legal repository) tells Claude not to mistake "we've never blocked this" for "this is fine," because sometimes a team has just never hit the issue. The skill builds its risk calibration from seed reviews, the past launch review docs read during setup, so an issue absent from them offers no evidence of how the team would rule. Claude is told to flag such items like this:

```
[UNTESTED — this issue hasn't come up in the seed reviews, calibration is a guess]
```